Reducing the variety of JSON output schemas is a usual remedy for compilation errors on Claude Opus 5.6 and Claude Sonnet 5.6, yet an application already down to one schema cannot reduce further. Such an application is still more exposed if it runs on Vertex AI or Amazon Bedrock, or uses a customer-managed encryption key or HIPAA readiness. Lowering the sending pace is the measure for those environments. The constraint at work is the schema compilation limit, error code `schema_compilation_rate_limit_exceeded`.